From memory, a developer on a music-licensing product typed `type: "multiagent"` into her agent definition. She wants the agent to split a sweep of several hundred catalog contracts among many agents, and a teammate asks her to confirm the exact value before merging.

The feature she is turning on is dynamic workflows in Claude Managed Agents, where an agent runs many agents in phases as a background workflow run. The type string for it carries a date suffix, `multiagent_20261001`:

```
multiagent: {type: "multiagent_20261001", workflows: {type: "enabled"}}
```

Two `type` fields appear here, and they hold different values. The outer one, on `multiagent`, is `multiagent_20261001`. The inner one, on `workflows`, is `enabled`. The object belongs on the agent, the persisted configuration created with `POST /v1/agents`. She also adds the system-prompt line that tells the agent when to start a run.